**We keep seeing repeat defects, and some of this batch already shipped. Does the NCR skill handle either of those, or is that all on me afterward?**

The ncr-writeup skill in Anthropic's Claude for Manufacturing plugin covers both. At the moment it writes a new nonconformance report (NCR), it has Claude search prior NCRs and CAPAs in the Microsoft 365 quality document library and report whether the earlier fix held. For shipped parts, the condition is containment, which is the work of establishing where the suspect parts physically are. Where containment places parts at a customer, the skill has Claude draft the escape notification automatically, against its contractual clock. That step produces a draft. The plugin's README says nothing is applied, sent or written to your systems without your say-so.